Retrieve a Memory, a beta endpoint of the Claude API, answers a successful request with status 200 and a JSON object describing the memory. The example response has ten fields, and `type` has the value `"memory"`. The other values shown here are placeholders:

```json
{
  "id": "id",
  "content_sha256": "content_sha256",
  "content_size_bytes": 0,
  "created_at": "2019-12-27T18:11:19.117Z",
  "memory_store_id": "memory_store_id",
  "memory_version_id": "memory_version_id",
  "path": "path",
  "type": "memory",
  "updated_at": "2019-12-27T18:11:19.117Z",
  "content": "content"
}
```